**Admins who act under their own name**

Three engineering directors at a retail company raise developer spend caps on request. They pass around one admin key, so the audit log shows the same entry whichever director made the change.

The Claude apps gateway admin API offers a second way to authenticate that suits people. It accepts a gateway bearer token whose `groups` claim includes one of the groups listed in `admin.admin_groups`. The action is audited as `oidc:<sub>`, where `sub` is the stable OpenID Connect user ID assigned by the identity provider, so each change traces to an individual. This method is preferred for human admins.

The gateway's operator lists the directors' group in `admin.admin_groups`. Such a token grants full access, not read-only access. Automations can keep using `x-api-key` keys, which audit as `admin-key:<id>`.